Output that joins with cTAKES, MedSpaCy, Comprehend Medical and Google Healthcare NLP is one benefit Anthropic claims for its clinical-note-extract skill: the README says those tools all emit the ConText three-axis model of assertion (presence, temporality, experiencer) that the skill uses. It names this assertion-axis normalization as one half of what the rules add. The other half, in this skill of the experimental Claude for Healthcare plugin, is procedural enforcement, covering refusal of more than one note per worker, span citations and parametric-leak suppression.